**Q: We've connected our ledger to Claude. Should we test it on the month we're closing right now?**

Pick a month you have already closed instead. A good first finance task for Claude uses your connected sources and templates and is easy for you to verify. Variance commentary for one cost center fits well, because in a closed month you already know the reason behind each variance and can compare Claude's explanations with it. For this test, leave that month's approved commentary out of the project, the place where Claude keeps your reusable files and instructions. Then open a chat in the project and ask for the draft.